**Seven deployment steps preceded by live git and build context**

Seven steps make up the deployment checklist in one of Anthropic's example plugin commands for Claude Code: (1) validate configuration, (2) build, (3) run pre-deployment tests, (4) deploy, (5) run smoke tests, (6) verify success and (7) update the deployment log. Two inline bash calls placed above the list supply current context, the first for the git state and the second for build info:

```markdown
!`git rev-parse --short HEAD`
!`cat package.json | grep -E '(name|version)'`
```

This command is `commands/deploy.md`, found in the examples of the plugin-dev command-development skill in claude-plugins-official.